**`review_date` and the end of a security posture attestation**

`review_date` is the field of the attestation activity that holds the end date saved with a Security posture attestation. From 00:00 UTC on that date, the attestation is not in effect. The date is absent from the response of the Claude Compliance API call `GET /v1/compliance/organizations/{organization_id}/security_posture`. In that response, the attestation's `state` field decides whether it is in effect, and the value `review_due` means that the end date has come.